A charge code that contains spaces or commas can be attached to a Claude project as written, provided it fits within 256 characters. A code built with combined emoji, or with certain Persian or Sinhala words, may not go through, because text that depends on invisible characters is rejected. These are the character rules for values in project tags, the feature in beta on Claude Enterprise plans that reports project spend by an organization's own codes.